Players of an online chess trainer discuss each finished game with Claude over a dozen back-and-forth turns. One Java client serves every player, so the traces show a long stream of calls with nothing to say which discussion each belongs to. The developer has been matching them up by timestamp.

OpenTelemetry tracing in the Anthropic Java SDK has a conversation ID for this. It is set in the request options of a single call, so one shared client can send a different ID with each request:

```java
var message = client.messages().create(params, RequestOptions.builder()
    .openTelemetry(OpenTelemetryRequestOptions.builder().conversationId("conv_42").build())
    .build());
```

`params` holds the usual message parameters, and `"conv_42"` stands for the discussion's own ID. Because the option covers one call, the trainer passes it on every turn. `RequestOptions` comes from `com.anthropic.core` and `OpenTelemetryRequestOptions` from `com.anthropic.core.opentelemetry`.